**`/bg` during a response**

`/bg` is the Claude Code command that sends work to a background session. Version 2.1.153, released May 28, 2026, changed what happened when the command was run while Claude was still responding. The in-progress response continued in the background session, whereas earlier versions had dropped it.